# Troubleshooting: a Claude Code skill, command, or hook didn't run

Two Claude Code errors stop a skill or command because of the text it contains.

## `No shell command in <name> was run`

**Cause.** A skill or command file can include a dynamic context command, written `` !`<command>` ``, which runs through the Bash or PowerShell tool. One of these commands holds a character that the tool refuses. Either tool rejects a raw control character other than a tab or newline. The PowerShell tool additionally rejects U+FEFF and U+180E.

**How to read it.** The message closes with the refused command, and every refused character appears as `�`. This example comes from the Bash tool:

```text
No shell command in /my-skill was run, because the Bash tool does not accept one of them: command contains control characters that would be hidden in the approval dialog. Unprintable characters are shown as � below: remove them from the skill or command file, or from the arguments or options substituted into it.
build.sh --target�dist
```

**Fix.** Locate each `�` and delete the character it represents. Look in the skill or command file, and also in the arguments or options substituted into the file.

## `more than 4,000,000 characters`

**Cause.** A skill, a command, or a prompt or agent hook went over the limit and didn't run.

**Fix.** When the cause is long text pasted as arguments, save that text to a file, run `/clear` because the text stays in the conversation, and pass the file's path instead.

**Warning.** An over-limit `PreToolUse` prompt or agent hook doesn't block a tool call that Claude makes directly. Switch to a command hook, which has no such limit.